**First time shipping something with tool use on the Claude API. What does "testing" even mean when the model is the one deciding what to call?**

It means testing the interactions: run Claude through a variety of scenarios and verify that it uses your tools correctly in each. With a `get_weather` tool, for example, you could try a direct weather question, a request that asks for Celsius, a question that needs no tool at all, and a case where the tool returns an error message. For each one, check whether Claude called the tool when it should have, whether the inputs were right, and how it handled the result. When a scenario goes wrong, review the tool's description first, since Claude relies heavily on descriptions to understand when and how to use a tool, then rerun the scenarios.